**Q: I see three "allow" options under restricted networking and can't tell them apart. What does each one let code in the sandbox reach?**

A Claude Managed Agents (beta) cloud environment with `networking` type `limited` has these three settings:

- `allowed_hosts` opens the hosts you list to sandbox code for any request. Go's module services are the exception.
- `allow_package_managers` opens the package manager hosts, which include every repository and path on `github.com`, `gitlab.com`, and `bitbucket.org`.
- `allow_mcp_servers` opens no host to sandbox code, because Managed Agents connects to MCP servers from Anthropic's servers.

So only the first two widen what code in the sandbox can reach. These are the Python spellings; Java, PHP, C#, and Go use camelCase or PascalCase names.